New files should be staged with `git add`, and commits with descriptive messages should be made at meaningful checkpoints during a session. Claude is given this duty by the example CLAUDE.md in Anthropic's GitHub repository anthropics/cwc-long-running-agents, even though the same Claude Code config already has an automatic commit. That automatic commit covers tracked changes, happens when the session ends, and is performed by the `Stop` hook.